**Frequently asked questions: what hill-climb reports show**

The claude-api skill's `/claude-api hillclimb` loop improves an app round by round against a fixed eval. It keeps its record in a flow directory, `.claude/hillclimb/<flow>/`, and regenerates an HTML report after each round with one of two builders.

**Where can I compare two transcripts next to each other?**
In the full viewer, `build-report.mjs`. It writes a self-contained `report.html` into the flow directory, and that page has side-by-side transcript comparison along with the exec-summary table, trend charts and the diff for each round.

**My report has no trend charts. Is it broken?**
It may have come from the lite builder, `build-report-lite.mjs`. Lite output is a summary table and one row per case, showing the primary metric in each round, with links to every trace file.

**Is the score trajectory file only written by the full viewer?**
No. Whichever builder runs, it writes `trajectory/scores.tsv`.

**Can I swap the lite report for a dashboard?**
You can add one, but `report.html` stays. A dashboard, a chart or an on-page diff is built as an extra page beside the report, following the "Pages beyond `report.html`" part of `shared/evals/report/SCHEMA.md`.

**I am climbing three flows at once. Is there one entry point?**
With the full viewer there is. Running `build-report.mjs --index .claude/hillclimb/` produces an `index.html` that links to each child flow's report. This option is a full-viewer feature.